**My team wants to read the prompts and responses from our workspace. Which of the Enterprise Frontier Safeguards data types should we be looking at?**

Look at Transcripts. A Transcript in Enterprise Frontier Safeguards (EFS, in beta) is a readable copy of a prompt and response, provided for your team to read. The other two categories won't serve this purpose. Sealed Safety Data does contain prompts and responses, along with model reasoning, but it is encrypted in Anthropic's format and your team can't read it. Safety Correspondence covers Safety Cases, Safety Notices, and your Safety Case Responses, and it never includes prompts or responses.